# Which recording action is allowed now? A decision guide for Zoom Video SDK cloud recording

The cloud recording guide in the partner-built Zoom plugin (Anthropic's knowledge-work-plugins repository) includes an example `RecordingManager` class for the Zoom Video SDK for Web. Before calling the SDK's recording client, obtained from `client.getRecordingClient()`, each of its four actions tests a condition and throws an error if the test fails. These rules belong to the example class.

**To begin recording,** use `start()`. It throws 'Cloud recording not available' when `canStartRecording()` is false, which indicates that cloud recording is not enabled for the session. It throws 'Already recording' when a recording is running. Otherwise it awaits `startCloudRecording()`.

**To take a break,** use `pause()`. A recording must be running, or the method throws 'Not currently recording'. The SDK call underneath is `pauseCloudRecording()`.

**To continue after a break,** use `resume()`. From any state other than paused it throws 'Recording not paused'. When paused, it awaits `resumeCloudRecording()`.

**To finish,** use `stop()`, which accepts two states, recording and paused:

```javascript
async stop() {
  if (!this.isRecording() && !this.isPaused()) {
    throw new Error('Not currently recording');
  }

  await this.recordingClient.stopCloudRecording();
}
```

These tests rest on the helpers `isRecording()` and `isPaused()`. Each compares `currentStatus` with a plain string ('Recording' or 'Paused') and with the matching value from the SDK's `RecordingStatus` import (`RecordingStatus.Recording` or `RecordingStatus.Paused`).

Failures can still come from the SDK calls themselves, and the guide's standalone examples wrap `startCloudRecording()` and `stopCloudRecording()` in try/catch.